**Worked example: timing an overnight agent job on Claude Platform on AWS**

A developer plans a Managed Agents session on Claude Platform on AWS, the Anthropic-operated service reached through AWS. The job should take about 9 hours. A simple script will start it, and SigV4 request signing is impractical there, so the developer mints a short-term API key with the token-generator package for the script's language and passes it as `api_key` on the client.

Two separate time limits matter.

**The key's lifetime.** It equals the smallest of the requested duration, the time until the underlying credential expires, and 12 hours.

| Requested | Credential expires in | Key lasts |
|---|---|---|
| 24 hours | 36 hours | 12 hours |
| 10 hours | 36 hours | 10 hours |
| 10 hours | 4 hours | 4 hours |

**The session's autonomous limit.** On this platform, a session that receives no user events may run for no more than 6 hours before reauthentication is required. A 9-hour job left alone exceeds that. Sending a user-role event of any kind allows it to continue.

The script has to make that call with a key that is still valid. With the third row's 4-hour key, it could not send an event at hour 6 without minting a new key. The developer requests 10 hours from a credential with 36 hours remaining, which covers both the user-role event and the rest of the run.